Snowflake, the data and AI platform, is available to buy through the Claude Marketplace. An organization that has an existing Anthropic commitment can apply that commitment to the purchase. The Snowflake listing carries a "Request to buy" option and invites organizations to contact the team to find the right purchasing path for them.